# Review comments on a team's Claude Code onboarding notes

A reviewer read a teammate's draft notes and compared each line with Claude Code release history.

```text
1. Save a memory quickly with the # shortcut.
2. List every tool of our MCP server in the permission rules.
3. Skills in /skills/ directories stay out of the slash command menu.
4. Prompt suggestions cannot be switched off.
5. Fork with: claude --continue --fork-session
```

**Line 1 is out of date.** Version 2.0.70 (December 15, 2025) removed the # shortcut for quick memory entry. The notes should say to tell Claude to edit CLAUDE.md.

**Line 2 can be shorter.** An MCP server supplies tools to Claude Code, and 2.0.70 added the wildcard `mcp__server__*`, which allows or denies all tools from a server in one rule.

**Line 3 is reversed.** Version 2.1.0 (January 7, 2026) made these skills visible in the menu by default. A skill that should stay out needs this in its frontmatter:

```yaml
user-invocable: false
```

**Line 4 is wrong.** A `/config` toggle to enable or disable prompt suggestions arrived in 2.0.71 (December 16, 2025). That version also made `/settings` an alias for `/config`, which is worth mentioning to newcomers.

**Line 5 could show the custom ID option.** Version 2.0.73 (December 19, 2025) let a forked session take an ID of your choosing when `--session-id` is combined with `--fork-session` and either `--resume` or `--continue`:

```bash
claude --continue --fork-session --session-id <id>
```